**Q: Can the MCP tunnel stack make its own CA and certificate, so I never have to build them by hand?**

Yes, with the setup token option in Claude Enterprise. The stack's setup component creates both the certificate authority (CA) and the server certificate for the proxy, `mcp-proxy`. It then uses an Owner's setup token to add the CA through the tunnel certificate API, which is in beta.

This option is last in the order of choices, for when neither of the others fits. Use your own server certificate if the CA key must stay out of the deployment, and your own CA if the deployment can't have a setup token or access `api.anthropic.com`. With a setup token, the CA key is in the deployment.